An online furniture store has 40,000 customer reviews to summarize. Its developer wrote a loop that sends each review to Claude's Messages API, waits for the answer and moves on, paying standard prices for summaries that nobody reads until the following week.

Claude Platform has a batch processing feature for this job: the Message Batches API. The developer submits many Messages API requests together, and the system processes them asynchronously, meaning in the background with no immediate reply. Usage is charged at 50 percent of standard API prices, and throughput goes up.

For the store, each review becomes one Messages request, and all 40,000 go into a single Message Batch in place of the loop. The developer then polls the batch status and retrieves the summaries once processing has ended.